Seeing `thinking_mismatch_allowed` on a Claude Haiku 5.5 request that used `thinking: {"type": "disabled"}` can be surprising, but it was observed when an edited history was sent with the beta header alone. The entry refers to thinking blocks from earlier turns that remain in the conversation and follow the edited content. Switching thinking off for one call does not stop the Claude API from comparing those older blocks with the history before them, a comparison named the preserved-thinking prefix check.